To learn how many times Claude called the web fetch tool during a Messages API request, read the response's `usage` object, the same place that holds `input_tokens` and `output_tokens`. Nested there is a `server_tool_use` object, and the count is its `web_fetch_requests` value. In this shortened excerpt, the value 1 means a single fetch call:

```json
{
  "usage": {
    "input_tokens": 25039,
    "output_tokens": 931,
    "server_tool_use": { "web_fetch_requests": 1 }
  }
}
```